**The React Native module map in the Zoom plugin**

The module map is a reference file in the `video-sdk` skill of the Zoom plugin, a partner-built Claude plugin for planning, building and debugging Zoom integrations. It is kept in Anthropic's knowledge-work-plugins repository on GitHub at this path:

```
partner-built/zoom-plugin/skills/video-sdk/react-native/references/module-map.md
```

The map sorts the Zoom Video SDK for React Native into three areas, each under its own heading: "Core wrapper", "Helpers" and "Types and enums". Every heading is followed by a short list of the modules or module groups that belong to that area.